**Shortest end-to-end snippet for letting Claude call MCP tools?**

*Anthropic TypeScript SDK. My Model Context Protocol (MCP) client is already connected. Just show me the rest.*

List the server's tools, convert them with `mcpTools()`, and pass them to the beta tool runner:

```typescript
import { mcpTools } from "@anthropic-ai/sdk/helpers/beta/mcp";

const { tools } = await mcpClient.listTools();
const finalMessage = await anthropic.beta.messages.toolRunner({
  model: "claude-opus-5-6",
  max_tokens: 1024,
  messages: [{ role: "user", content: "Use the available tools" }],
  tools: mcpTools(tools, mcpClient)
});
console.log(finalMessage.content);
```

`toolRunner()` passes the inputs that the model generates to the right tool and sends each result back to the model. If a tool returns a value the Claude API doesn't support, such as a resource link, the runner sends Claude a tool result with `is_error: true`.